**Annotated Python: matching Activity Feed entries to a compromised key**

When a Compliance Access Key or an Admin API key leaks, delete it immediately. The deletion applies from the next request, without a grace period. Rotate any downstream credentials that the key could reach, and use the Compliance API Activity Feed to look for what the key did.

Calls to the Compliance API show up as `compliance_api_accessed` activities. Narrow the query on the server:

```
GET /v1/compliance/activities?activity_types[]=compliance_api_accessed
```

Matching on the key happens in your client. These helpers take the activity objects that you fetched:

```python
def compliance_calls(activities, api_key_id):
    return [
        a for a in activities
        if a["actor"]["type"] == "api_actor"
        and a["actor"]["api_key_id"] == api_key_id
    ]

def admin_calls(activities, admin_api_key_id):
    return [
        a for a in activities
        if a["actor"]["type"] == "admin_api_key_actor"
        and a["actor"]["admin_api_key_id"] == admin_api_key_id
    ]
```

`compliance_calls` applies to both key types and runs on the filtered results.

`admin_calls` is for an Admin API key, which can also call the Admin API. Those calls are recorded under other activity types, so the filtered query never returns them. Run a second query without the `compliance_api_accessed` filter and pass those results in.

The two functions need different arguments. A key's `admin_api_key_id` has a different prefix from its `api_key_id`, so passing one ID to both functions will miss matches.

Read an empty result from `compliance_calls` with care. Some Compliance API calls leave no activity in the feed, and that includes calls that succeed. An empty list therefore does not show that the key went unused.